Lena tried an automated review script on a shared lab server for an afternoon and now wants to remove what it left behind. She has looked through the repository it reviewed and found nothing there to delete.

The script was `scheduled_review.py`, the Python companion to the Claude Cookbook's scheduled repository reviewer on the Claude Agent SDK. Its state lives in two places. The first is `.last_review_session`, the session file kept beside the script in its service directory:

```
rm /srv/reviewer/.last_review_session
```

The second is the set of session transcripts that the runs wrote under `~/.claude/projects/`. Deleting the matching project folder there removes them. If `CLAUDE_CONFIG_DIR` was set, the transcripts are in the `projects/` directory under that location instead. With the session file gone, any later run of the script reviews cold and builds a new baseline.